**Q: I assumed the hillclimb report would break unless I filled in splits, judge explanations and the rest with placeholder values. My little eval has none of that. Do I need to stub it all out?**

You don't need placeholders. The hillclimb renderer, which turns `state.json` into `report.html`, shows what is present and hides what is absent. In the v2 schema, every field is optional unless it is marked required.

A minimal state containing just `metrics`, `variants` and `examples` renders fine. If your eval later grows, a maximal state works as well: reps, splits, judge explanations, attachments and confidence intervals (CIs) all get rendered when the state contains them. For your small eval, leave the unused fields out.